**Q: I'm not technical and I have no idea how to lay out folders or format config files. Can I still make a skill for Claude?**

You can, because Claude can do the assembly. An Agent Skill is a folder that holds a file called SKILL.md, containing instructions in Markdown, along with any resources the job needs. Anthropic's description of the process is that you describe what you want and Claude takes care of three things: it generates the folder structure, it formats the SKILL.md file, and it bundles your resources. Your contribution is the description of the skill and the resources you want it to include.